**Q: Does Anthropic go looking for people's personal details to train Claude on?**

Anthropic says it does not actively set out to use personal data to train its models. That is different from promising that the training data contains none. Publicly available information from the Internet is one of the sources of training data, and a large amount of what is on the Internet relates to people. As a result, Anthropic's training data may incidentally include personal data.

When personal data does turn up in the training set, Anthropic uses it only to help its models learn about language and how to understand and respond to it.